Claude Models on Google Cloud (Anthropic managed) changes two things about using the Rate Limits API, the Admin API endpoints for organization and workspace rate limits. First, the endpoints that can be called there are the ones that read limits. Second, the connection details differ: requests go to the platform's base URL rather than `https://api.anthropic.com`, and they authenticate with the platform's credentials rather than an Admin API key.